Which voice agent does a given phone number route to? A user of Vapi, the platform for phone-based voice AI agents, can have Claude answer that, since Claude can view the user's numbers along with the agent behind each one. Tools named `list_phone_numbers` and `get_phone_number` are among those for phone numbers, and both are part of the Vapi MCP connector.